**Q: Say a search turns up one trial that looks a lot like mine. How does the clinical-trial-protocol-skill get the full details on it, like who was eligible and what was measured?**

The tool for that is `get_trial_details`, provided by the clinical trials MCP server that Anthropic's clinical-trial-protocol-skill requires. It takes the trial's `nct_id`, an identifier such as "NCT04267848", and returns comprehensive details for that specific trial: eligibility criteria, outcomes, study design and contact information. The same server offers a second tool, `search_clinical_trials`, which finds trials by condition, intervention, sponsor, location, status and phase. The search tool locates trials, whereas `get_trial_details` looks up a single trial by its identifier.